The `Dockerfile` for adding a forward proxy's certificate authority (CA) to an MCP tunnel image in Claude Enterprise has four lines. It takes the base image from the `IMAGE` build argument and copies `forward-proxy-ca.crt` to `/etc/ssl/certs/` with mode 644. Create it in the directory that holds the certificate:

```dockerfile
# check=skip=InvalidDefaultArgInFrom
ARG IMAGE
FROM ${IMAGE}
COPY --chmod=644 forward-proxy-ca.crt /etc/ssl/certs/forward-proxy-ca.crt
```